**Where do diligence-grid's results end up? I was thinking of giving the writer a Box connector so it can upload them itself.**

The README advises against that. In the `diligence-grid` template from anthropics/claude-for-legal, the `grid-writer` worker produces three files:

```
./out/diligence-grid-<date>.csv
./out/diligence-grid-<date>_sources.csv
./out/diligence-grid-<date>-summary.md
```

Move them to your deal folder, Google Drive, iManage workspace or Box folder through your deploy pipeline. `grid-writer` is the tier that holds the `Write` tool and has no connectors, and the README says not to give it an MCP for uploading. A handoff to your own upload step is cleaner and keeps the Write tier isolated.